A code-review startup wants to register a client's encryption key from a script. A developer plans to run the standard Admin API sequence for customer-managed keys from start to finish: create, validate, attach.

For a customer's key under Enterprise Frontier Safeguards (EFS) on Claude Platform, the sequence differs in two ways. While creating and validating the external key, which is Anthropic's record of the customer's key, the developer also sets the customer's user profile ID. The field is `user_profile_id`, spelled `userProfileId` in Java, `userProfileID` in PHP, and `UserProfileID` in C# and Go. The developer then stops before the attach step. The key is supplied later as `external_key_id` when the workspace linked to that customer is created. During the beta, the startup talks to its Anthropic account team before registering the key.